**Q: Subagents on a tight budget with Claude Opus 5 as the coordinator: good idea?**

It can be, provided you cap delegation. Claude Opus 5 coordinates teams of subagents (helper agents that take on parts of a task) well. Writer-verifier patterns, in which one agent produces work and another checks it, are effective, and cases of agents overwriting each other's work are few.

Cost is the part to manage. Claude Opus 5 delegates to subagents more readily than prior models, and delegation multiplies cost and time when applied to small tasks. It pays off for genuinely independent, sizeable tracks of work. For a cost-sensitive workload, tell the model which scenarios warrant delegation, or set deterministic caps on how many agents can be launched.